WeInc is a plugin in the Claude marketplace, filed under the Websites category. Its listing describes it as a way to get "a live website with its own link in seconds, right from Claude." The listing gives two ways to start: the user can describe their business, or they can paste a page from the chat. In either case, WeInc says, the plugin puts the result online.